**Q: How should I declare tool arguments in an MCP TypeScript SDK v2 server, and what if I want calls with unexpected arguments refused?**

Declare them as Zod object schemas. The quality checklist in the mcp-builder skill's Node/TypeScript SDK v2 guide (anthropics/skills repository) asks that tool inputs be object schemas built with the `zod` library, carrying constraints and `.describe()` text. A minimal schema with a description looks like this:

```typescript
import * as z from "zod/v4";

const inputSchema = z.object({ name: z.string().describe("Who to greet") });
```

For tools where unknown arguments should be rejected, the checklist says to use `z.strictObject`. The v1 style of passing a raw shape, such as `inputSchema: { q: z.string() }`, becomes `inputSchema: z.object({ q: z.string() })` in v2.